**Lab exercise: three token counts with the Claude Python SDK**

This exercise uses `client.messages.count_tokens`, the Python SDK method that returns a request's input token total without creating a message. All three steps target `claude-opus-5-6`.

**Step 1: text.** Create a client and count a system prompt with one greeting.

```python
import base64
import anthropic

client = anthropic.Anthropic()

response = client.messages.count_tokens(
    model="claude-opus-5-6",
    system="You are a scientist",
    messages=[{"role": "user", "content": "Hello, Claude"}],
)
print(response.json())
```

The expected output is `{ "input_tokens": 14 }`.

**Step 2: a client tool.** A client tool is described by three fields: `name`, `description` and `input_schema`. Pass a list of them as `tools`.

```python
weather_tool = {
    "name": "get_weather",
    "description": "Get the current weather in a given location",
    "input_schema": {
        "type": "object",
        "properties": {
            "location": {
                "type": "string",
                "description": "The city and state, e.g. San Francisco, CA",
            }
        },
        "required": ["location"],
    },
}

response = client.messages.count_tokens(
    model="claude-opus-5-6",
    tools=[weather_tool],
    messages=[{"role": "user", "content": "What's the weather like in San Francisco?"}],
)
print(response.json())
```

This request, which has no system prompt, prints `{ "input_tokens": 403 }`.

**Step 3: an image.** Read a JPEG of your own, encode its bytes as base64, and place the image block next to a text block in the user message. Base64 is required, because the counting endpoint rejects `url` and `file` sources.

```python
with open("photo.jpg", "rb") as f:
    image_data = base64.standard_b64encode(f.read()).decode("utf-8")

response = client.messages.count_tokens(
    model="claude-opus-5-6",
    messages=[{"role": "user", "content": [
        {"type": "image", "source": {
            "type": "base64", "media_type": "image/jpeg", "data": image_data}},
        {"type": "text", "text": "Describe this image"},
    ]}],
)
print(response.json())
```

Record the `input_tokens` value that your image produces and compare it with the totals from the first two steps.